**Our architecture review asks for the release status of every dependency. What do I write down for OpenTelemetry export of Claude traces, and does the answer change by platform?**

Write down "stable." OpenTelemetry export, which sends traces of Messages API requests and Managed Agents sessions to your observability platform, has stable status, and the status is the same on each of the three supported platforms:

| Platform | Status |
| --- | --- |
| Claude API | Stable |
| Claude Platform on AWS | Stable |
| Claude Models on Google Cloud (Anthropic managed) | Stable |

On Google Cloud, the supported offering is the Anthropic-managed one, so record that full name in your review.